**Q: MCP tools are "model-controlled", so my app can just run whatever the model asks for without bothering the user, correct?**

That's a misreading. In the Model Context Protocol (MCP), model-controlled means the language model can discover and invoke tools automatically based on context and the user's prompts. Specification version 2026-07-28 still says there SHOULD always be a human in the loop who is able to deny tool invocations.

Two security recommendations for clients involve the user directly. A client SHOULD prompt for user confirmation on sensitive operations. It SHOULD also show the tool inputs to the user before calling the server, to avoid malicious or accidental data exfiltration. The timing matters: the user sees the arguments before they are sent to the server.